**Provisioning, sharing and publishing skills in Claude**

Provisioning, sharing and publishing are the ways that skills, which give Claude specialized knowledge and workflows, reach other people on Team and Enterprise plans. Organization owners can provision skills for all users through organization settings. Individuals can share a skill with colleagues if an owner has enabled sharing, or publish it to the organization if an owner has turned on publishing. On all other plans, each person uploads skills to their own account.